**Q: My understanding is that the accuracy check in Anthropic's pitch-deck skill only compares slide numbers with the source files. Is that all it does?**

That is one of five items. The pitch-deck skill in the anthropics/financial-services repository populates investment banking PowerPoint templates, and the Data Accuracy part of its Final Quality Checklist asks for all of the following before delivery:

1. All figures match the original source documents.
2. Calculated values are verified against the formulas in `calculation-standards.md`, a reference file of financial formulas such as CAGR and consensus.
3. Years and time periods are correct.
4. Company and competitor names are spelled correctly.
5. The same figures are identical across all slides where they appear.

The fifth item compares slides with each other, so a figure repeated on two slides must agree in both places.